Changes to connector access in Claude Enterprise affect members differently depending on direction. Connectors are the links that let Claude reach applications such as a drive or ticket tracker. Widening access costs members nothing. Narrowing it ought to be handled with care, because revoking write access or removing a connector breaks the workflows members built on it. Best practice is to announce any access change so that members are aware of it.